**Schema time points in the NIH/FDA clinical trial protocol template**

Section 1.2 Schema of the NIH/FDA clinical trial protocol template holds the diagram that summarizes a study, and Section 1.3 Schedule of Activities lists the procedures done at each visit. The template, an asset of the clinical-trial-protocol skill in Anthropic's healthcare GitHub repository, says the time points indicated in the diagram should correspond to those in the schedule. Its examples of such time points are "Visit 1, Day 0" and "Visit 2, Day 30 ± 7".